**Claude Dashboards and its renaming**

Claude Dashboards launched in beta in October and let teams ask quick questions of their company's data in tools like Amazon Redshift, BigQuery, and ClickHouse. On November 10, 2026, it became generally available under the name Claude Data. Anthropic said it changed the name because the way companies use their data is broader than dashboards, and the product now covers how they work more broadly.